The author of a Ruby plant-nursery stock checker copies an idea from a colleague's TypeScript code and looks for a place to put a "live output" flag in the arguments that create the agent. The Ruby version needs no such flag.

Where streaming is switched on in the Claude SDK tool runner (beta), the helper that runs tools when Claude calls them, depends on the language. Python and TypeScript take a parameter at creation time: `stream=True` and `stream: true`. C#, Java and Ruby create the runner without a stream parameter and call a method on it afterward: `Streaming()`, `streaming()` and `each_streaming` respectively. With `CheckStock` as the nursery's own tool class:

```ruby
client = Anthropic::Client.new
runner = client.beta.messages.tool_runner(
  model: Anthropic::Model::CLAUDE_OPUS_5_6,
  max_tokens: 1024,
  tools: [CheckStock.new],
  messages: [{role: "user", content: "How many olive trees are left?"}]
)

runner.each_streaming do |stream|
  stream.each { |event| puts event }
end
```